**Letting the environment choose the region for Claude on Bedrock in Ruby**

When a deployment already exports `AWS_REGION`, Ruby code calling Claude on Amazon Bedrock (`bedrock-runtime`) can leave the region out, because the argument-free `Anthropic::BedrockClient.new` reads it from that variable. This example requests global cross-region inference for Claude Opus 4.6:

```ruby
require "anthropic"

client = Anthropic::BedrockClient.new

message = client.messages.create(
  model: "global.anthropic.claude-opus-4-6-v1",
  max_tokens: 256,
  messages: [{role: "user", content: "What is a Ruby block?"}]
)
```

To fix the region in code, pass `aws_region: "us-west-2"`, which suits the US regional ID `us.anthropic.claude-opus-4-6-v1`. The latest SDK's default API version, `2026-10-21`, can cause a 400 error on Bedrock models numbered 4.6 or lower, so an earlier SDK version should stay pinned.